**Q: We're hardening a high-volume Zoom REST client. What baseline does the Zoom plugin's runbook set for paging and retries?**

For paging, the REST API preflight runbook in the partner-built Zoom plugin (Anthropic's knowledge-work-plugins repository) says to handle `next_page_token` where applicable. For retries, it says to implement retry and backoff on 429 and transient 5xx responses, and its "Minimal Retry Policy" has three rules:

- On 429 or 5xx, use exponential backoff with jitter, meaning growing waits between attempts with some randomness added.
- Respect retry headers when they are provided.
- Put high-volume endpoints behind queue or batch workers.

The third rule is the one most relevant to a high-volume client. The runbook attributes 429 spikes to a missing backoff or queue strategy.